Hannah has Claude-written summaries for every fragment of her company wiki and is unsure what to hand to the embedding model: the summary, the fragment, or both in some order. Contextual Embeddings, as built in the Claude Cookbook guide "Enhancing RAG with Contextual Retrieval" (September 13, 2024), embeds both as a single string. The generated context comes first, then a blank line, then the original chunk. In the guide's Python class `ContextualVectorDB`, the line is:

```python
"text_to_embed": f"{contextualized_text}\n\n{chunk['content']}"
```

`contextualized_text` is Claude's short description of where the chunk fits in its document, and `chunk['content']` is the unchanged chunk. One caution applies to Hannah's setup. Some embedding models have fixed input token limits, so worse retrieval after this change may mean that the longer strings are being truncated. In that case she should consider an embedding model with a larger context window.